An illustrator has landed his first American customers, and tax paperwork has started arriving with the contracts. He wants to understand what each form is asking and get it filled in.

Basic Docs, a plugin on the Claude marketplace, includes basicdocs-freelancer-us, which covers IRS forms for a freelancer or contractor paid by US clients. The listing names four forms: the W-9, the W-8BEN, the SS-4 for an employer identification number, and the 1040-ES for estimated tax. For these forms the component explains what each one asks and fills it. The illustrator can bring up a form such as the W-8BEN or the W-9 in the chat, learn what it asks, and have it filled from his answers. According to the listing, Basic Docs is not legal advice and hands nothing in.